Devon freelances for a language tutoring startup, where his TypeScript app calls Anthropic through the google-cloud-sdk package at version 1.0.0. He groups related messages into conversations with a small layer of his own. A teammate said the SDK now has API support in that area, yet Devon could find no trace of it in his installed copy.

The teammate is thinking of message threads. Version 1.1.0 of the google-cloud-sdk package in Anthropic's TypeScript SDK added API support for message threads on 2026-10-22, one day after 1.0.0 was released. Devon's copy is one release too early, so upgrading to 1.1.0 lets him look at the feature and judge whether it fits his app.

Anyone coming from 0.2.0 or earlier also crosses version 1.0.0 (2026-10-21) on the way to 1.1.0. That release added support for API version 2026-10-21 and was marked as a breaking change.